Kwame, an IT administrator at a publishing house, pulls the workspace list for a bot identity and finds a row at the very top that he does not remember adding. He wonders whether a colleague granted access without telling him.

The row may be an implicit membership. When a service account has no explicit membership in the default workspace, the Claude API's List Workspaces For Service Account endpoint (`GET /v1/organizations/service_accounts/{service_account_id}/workspaces`) returns the implicit membership as the first entry on the first page. The entry is marked with this field:

```json
{
  "implicit": true
}
```

Checking `implicit` on that first entry tells Kwame whether he is looking at the implicit default-workspace membership. Calling the endpoint requires an `org:admin` OAuth access token, from `ant auth login --scope org:admin` or a workload identity federation rule. Admin API keys are not accepted.